**Review notes: an order-support agent on the Messages API**

The agent under review gives Claude three tools: one that looks up an order, one that looks up a shipment, and computer use, a tool that Anthropic provides. The reviewer left four comments.

**1. The tool descriptions are incomplete.** Each description says what the tool does and stops there. To get tool calls right, a description should tell Claude when to call the tool and when not to. Please add both parts to the order and shipment tools. Add an eval as well, that is, a test of the tool calls the agent makes, and turn on strict tool use.

**2. Independent lookups run one after the other.** The order lookup and the shipment lookup each start from the order number the customer supplies, and neither needs the other's result. Tool calls that are independent in this way should run in parallel, which shortens the wait.

**3. Computer use is applied too broadly.** The agent relies on it for two systems. The returns system can be reached another way, so computer use should be dropped there. The old warehouse program has no other way in, and that is the situation computer use should be kept for, so it can stay.

**4. Nothing tracks spending.** Three steps reduce what a tool-using agent costs. Measure how many input tokens each request contains, cache the tool definitions, and use programmatic tool calling. None of the three is in place yet.